# Code review: adding `send_to_user` to a Claude Fable 5 agent

**The change.** An asynchronous agent gains a tool for showing the user a message mid-task without ending its turn. The submitted definition:

```json
{
  "name": "send_to_user",
  "description": "Display a message directly to the user. Use this for progress updates, partial results, or content the user must see exactly as written before the task finishes.",
  "input_schema": {
    "type": "object",
    "properties": {
      "message": {
        "type": "string",
        "description": "The content to display to the user."
      }
    },
    "required": ["message"]
  }
}
```

The author's notes say that the handler shortens `message` before display, that the system prompt is unchanged, and that a follow-up will have the agent report every step through the tool.

**Comment 1: definition approved.** One required string property, `message`, is the recommended shape.

**Comment 2: remove the shortening.** Tool inputs are never summarized, which is why this route delivers content intact. The handler should render the input directly in the UI and return a simple acknowledgement as the tool result.

**Comment 3: the system prompt has to change.** Without an instruction there, Claude Fable 5 rarely calls this tool, so registering it is insufficient. Please add:

```text
Between tool calls, when you have content the user must read verbatim (a partial deliverable, a direct answer to their question), call the send_to_user tool with that content. Use send_to_user only for user-facing content, not for narration or reasoning.
```

**Comment 4: drop the follow-up.** Step-by-step narration and internal reasoning do not belong in `send_to_user`. Over-calling it with material that is not meant for the user defeats the reason for having it. The second sentence of the prompt above sets that limit.